Halfway through a project on an industrial company, a junior analyst asks Claude for the report's charts and then realizes that nobody has done the valuation. He wonders whether the chart work will carry on regardless.

Under the initiating-coverage skill in Anthropic's financial-services repository, it should not. The skill splits an equity research initiation report into five tasks and gives this protocol for a failed check:

```
IF prerequisites are missing:
1. Stop the current task
2. Identify which prerequisite task(s) need to be completed
3. Execute the missing task(s) first
4. Return to current task once prerequisites are met
```

Chart generation is Task 4, which needs the Task 2 model and the Task 3 valuation. The chart work therefore stops, Task 3 is identified as missing and done first, and Task 4 resumes afterward. The skill runs one task per request, so he asks for each one explicitly.